**Five balance reports in TRES Finance, compared**

"I need balances" can mean a current snapshot, a past point in time, or a trend. The `tres-report-advisor` skill, which recommends reports within the TRES Finance plugin for Claude Code, separates five options.

| Report | API type | Use |
|---|---|---|
| Asset Balances | `RAW_BALANCES` | Current quantity, fiat value and cost basis |
| Asset Balances V2 | `RAW_BALANCES_V2` | Current balances in a cleaner layout for sharing |
| Asset Balances + Time Capsule | `HISTORICAL_BALANCE` | Balances reconstructed at a past date |
| Asset Balances - Archives | `ARCHIVED_BALANCES` | Balances from a specific past commit snapshot |
| Balance Trends | `BALANCE_TRENDS` | Current against previous balance, for change detection |

The two historical reports differ in their dependence on a commit, a snapshot of the data collected at a given time. Time Capsule rebuilds balances for any past date and needs no earlier commit, and the skill calls it best for most users. Archives reads from real commit snapshots, so it suits cases where the exact data gathered at that moment is required. If nothing was committed for the target date, Archives has no data while Time Capsule does. Asset Balances V2 does not support Time Capsule.

Asset Balances also answers part of a staking question. For current staking position balances, the skill says to filter it to Balance State = "Locked" or "Claimable". The individual reward transactions behind a rollup, meaning an aggregated entry, come from a different report, Rollup Breakdown.